**Q: I set `quickEntryDefaultShortcut` to `false` to get rid of the hotkey, and Claude Desktop still opens Quick Entry. Bug?**

No. In Claude Desktop on third-party deployments, this key is a string, and the value for no shortcut is `off`. Claude treats a value it doesn't accept as though the key were unset, so the built-in shortcut stayed active. Three kinds of value work:

- A combination: `Ctrl`, `Cmd` or `Super` together with `Alt` or `Shift`, plus one more key that isn't `Insert`, `Capslock` or `F5`. Key names are case-sensitive.
- `off`, for no shortcut.
- `double-tap-option`, on macOS only.

While Claude is running, other apps never receive the shortcut, so pick a combination that your users don't need elsewhere.